# Incident review (illustrative): a dashboard with no Claude API spans

**Summary.** In this example, a support-ticket service moved from `anthropic` Python SDK 0.x to 1.x. Claude API calls kept succeeding, but the latency dashboard showed no spans for them, and nothing in the logs hinted at a fault.

**Cause.** SDK 1.x makes its requests with `httpx2`, the maintained fork of `httpx`. The service traced HTTP with OpenTelemetry's `HTTPXClientInstrumentor`, which works by patching `httpx`. The instrumentor still imported cleanly and still patched `httpx`, but the SDK's requests no longer went through that module. Sentry's `httpx` integration has the same blind spot, as do the stubbing and recording tools `respx`, `pytest-httpx` and `vcrpy`.

**Rejected idea.** One engineer suggested installing an instrumentation package with a name ending in `-httpx2`. That swap is not the recommended fix. A name of that pattern must also be confirmed as a real release with actual contents before anyone depends on it.

**First attempt.** The team called `httpx2.alias_httpx()` inside the telemetry setup function, which ran after the instrumentor and `httpx` had been imported. Startup failed with `RuntimeError`, because the alias refuses to run once `httpx` or `httpcore` is loaded.

**Fix.** The call moved to the opening lines of the entry point, ahead of the instrumentation import and ahead of `httpx`:

```python
# first lines of the service's entry point
import httpx2

httpx2.alias_httpx()

import httpx  # httpx.Client is httpx2.Client
```

From that point `httpx` is the `httpx2` module, so the instrumentor patches the code that the SDK really uses and the spans return.

**Notes for later changes.** New imports go below the alias call, never above it. A duplicate call does no harm, because a second invocation is a no-op. The technique suits this service because it is an application; a library must not place the call on its import path.